The non-boolean advanced options of `ZoomMtg.init()` in the Zoom Meeting SDK Web Client View number six. `helper` is the path to helper.html (default `''`). `externalLinkPage` names the page for external links. `webEndpoint` is for ZFG environments. `meetingInfo` is an array of strings saying which meeting info to display. `inviteUrlFormat` sets a custom invite URL format (default `''`). `loginWindow` is an object giving the login popup size. The Zoom plugin's `zoom-meeting-sdk-web-client-view` skill shows this default for the last one:

```javascript
ZoomMtg.init({
  leaveUrl: '/meeting-ended',
  loginWindow: {width: 400, height: 380}
});
```